The statement-of-facts (SoF) chronology is an on-request variant of the chronology skill in the litigation-legal plugin of Anthropic's claude-for-legal repository. It filters the timeline to 🔴 Key events and relevant 🟡 events only. The result is presented as prose in chronological narrative order and acts as the skeleton for a brief's fact section. Each paragraph covers one event or one tightly linked cluster of events and includes record citations.